**Q: The new Intuit QuickBooks plugin in Claude is only for categorizing and reconciling transactions, right?**

No, it covers more than that. Besides categorizing transactions, matching them with invoices and bills, and reconciling accounts, the Intuit QuickBooks plugin for Claude lets you manage bills and see which customers owe you money. You can also use it to check whether you can cover payroll, and to pull your profit and loss or your cash flow. These capabilities are listed in the Claude changelog entry of December 7, 2026, which announced the plugin.